To give Claude a plain string from a tool's output, the Ruby client in the Model Context Protocol (MCP) client tutorial keeps the text blocks and drops the rest. It applies `filter_map { |content_item| content_item["text"] }.join("\n")`, which skips items without text and puts a newline between those that remain. A value that turns out not to be an array is passed through `to_s` instead. The filtering is needed because the `content` of an MCP tool result is a list that may contain different block types.